**Specification sketch: what to store with each eval case so it can be audited**

An eval for a Claude API application is easier to audit when each case record holds the right data from the start. The record below is an example, and its field names can be adapted.

```json
{
  "case_id": "inv-042",
  "prompt": "Which invoice in the attached ledger is overdue?",
  "gold": "Invoice 7",
  "grader_description": "Pass if the reply names invoice 7 and no other.",
  "provenance": "human-verified"
}
```

**Auditor inputs.** A per-case LLM auditor (one isolated model call per case, suited to sets beyond a few hundred items) takes three things: PROMPT (`{prompt}`), REFERENCE ANSWER (`{gold}`) and GRADER BEHAVIOUR (`{grader_description}`), which explains how pass or fail is decided. Its instructions say "Be conservative - only flag when reasonably confident" and request yes or no per issue, with a one-line reason for every yes.

**Provenance.** The tag records whether the ground truth is human-written, human-verified or a model's outputs, and in the last case which model. Reference-match scoring leans toward the model that wrote the references. The tag matters most in a migration, where gold from the incumbent model guarantees it the best look and costs the successor for every stylistic difference. In that situation, prefer a rubric or pairwise judge to reference similarity, or have a human verify a sample of references first.

**Auditor output.** Each verdict is JSON with `case_id`, a `flags` object whose entries have the shape `{"flagged": bool, "reason": "..."}` under each flag name, and `overall` set to `"ok"`, `"review"` or `"broken"`. Verdicts are clustered by flag type, and the IDs let the report cite example cases for the top issues.